**New spans after upgrading the Anthropic Python SDK**

An application that registers a global OpenTelemetry tracer provider will see additional spans in its exported traces once it upgrades to version 1.14.0 of the Anthropic Python SDK. The SDK creates them with that provider, and its requests also carry trace context headers supplied by the global propagator. This is the native OpenTelemetry tracing support that the release of 2026-10-14 introduced. Two switches turn it off: pass `open_telemetry=False` to the client, or set an environment variable as shown here.

```bash
ANTHROPIC_OPEN_TELEMETRY=false
```